`PostToolUse` hooks in Claude Code's managed settings changed in Claude Desktop v6.28899.2, released on 2026-11-19. They stopped running for tool calls that are refused before the tool started. The consequence shows up in logging: if such a hook writes a log, that log loses the entries it used to get for those refused calls.